**Leaving an optional credential field empty**

A library's systems administrator, Yuki, is adding a catalog vendor's connector in Claude. She has a client ID but no secret, and the form marks both fields as optional.

The form belongs to the `custom_connection` authentication type, where each customer enters the OAuth client that Claude should use. If Yuki leaves an optional client secret blank, Claude uses her client ID as a public client.

Leaving an optional client ID blank has a different result. Claude falls back to its standard order:

1. Anthropic-held credentials for that URL, if Anthropic holds any
2. A Client ID Metadata Document (CIMD)
3. Dynamic Client Registration (DCR)

These fallbacks apply to optional fields, and the connector's developer decides which fields are optional.